**Q: Does the endpoint for listing Claude Tag Bundles show every Bundle that exists for my organization?**

Not quite. A Bundle in Claude Tag holds Plugins, GitHub repositories, credentials and domains. List Bundles in Anthropic's beta Organization API returns the organization's Bundles, ordered newest first by `created_at`:

```
GET /v1/organizations/claude_tag/bundles
```

The one exclusion is a Bundle that Claude Tag manages for itself, which does not appear in this list. If you use the response as an inventory, treat it as the organization's Bundles minus any that Claude Tag manages on its own behalf.